A data analyst reviewing traces at a Claude Enterprise insurance broker notices gaps. For some Word sessions the earliest activity is missing, and one user's whole morning is absent.

The way Claude for M365 (the Claude add-ins for Excel, PowerPoint, Word, and Outlook) loads its settings can explain both. When a custom OpenTelemetry collector is set in the Claude admin console, the add-in has to read that setting first. Traces and diagnostic logs sent before the answer arrives go to Anthropic's collector instead of the organization's. They pass through the allowlist filter, which strips prompt and tool content.

The add-in makes one read and up to three retries. If all four fail, traces and diagnostic logs continue along the filtered route to Anthropic, and none reach the organization's collector. That lasts until a later read succeeds, usually when the add-in next loads.